**Case studies: three teams, three Claude model proposals**

These illustrative cases show how workload shape decides a cost proposal on the Claude API.

*The catalog team* extracts product fields at high volume, and a validator checks each output. They propose the smallest Claude model. The fit is good: that model suits high-volume work with checkable results. The caution is accuracy. On knowledge questions it cost a fraction per question of the model one tier below Claude Fable 5.1, but was markedly less accurate, so it should stay out of long agentic loops.

*The coding-agent team* runs Claude Fable 5.1 and argues for the tier below, citing a sample of everyday tickets on which both did equally well. There is precedent: on a coding subset that both models largely saturate, Anthropic found the lower model at its default effort (the setting trading cost for intelligence) matching Claude Fable 5.1 for a fraction of the cost. Their sample is still insufficient. Ordinary tasks hide differences and make the cheapest option look best, while the bill turns on whatever the cheaper model fails. They are asked to rerun the comparison on the hardest tenth of their tickets.

*The refactoring team* wants an orchestrator, meaning a frontier model that plans and delegates to cheaper workers. Their job is a sequence where each step depends on the previous one, and it fits in one context window. The proposal is declined, because they would be paying for a plan, a handoff and a merge with no bulk to hand off. In every measured case of that kind, the coordinator's model by itself at lower effort did better. Many independent pieces exceeding any context window would be different: there the pattern cost about half the frontier model solo, at a lower score.